**Should I wrap `EnvironmentID` in `anthropic.String` like I do for the session title? I figured all strings needed it.**

No, the two fields differ. In Anthropic's Go SDK, `anthropic.BetaSessionNewParams` for a Claude Managed Agents session takes `EnvironmentID` as a plain string: the ID of an environment that already exists, such as the `environment.ID` returned by `client.Beta.Environments.New`. `Title`, the session's label, is the one that uses `anthropic.String`. Both sit alongside `Agent`, which references your existing agent.

```go
session, err := client.Beta.Sessions.New(ctx, anthropic.BetaSessionNewParams{
    Agent:         anthropic.BetaSessionNewParamsAgentUnion{OfString: anthropic.String(agent.ID)},
    EnvironmentID: environment.ID,
    Title:         anthropic.String("Quickstart session"),
})
if err != nil {
    panic(err)
}
```